# Holding users in the new deployment with MDM or a bootstrap server

After a move from Claude Enterprise, admins want people to stay in Claude Desktop on a third-party provider (Claude Desktop on 3P). Devices run from the Enterprise Admin Console must not receive the keys described here; they are for MDM profiles and bootstrap servers. While some devices still await an update, the managed profile carries `disableDeploymentModeChooser` with the value `true`, and so does a bootstrap server's response. The main key, supported from Claude Desktop 4.16336.0, is `deploymentMode` with the value `3p`, placed in the profile holding the provider or bootstrap keys.